An analyst at an engineering consultancy pulls adoption numbers from the Claude Enterprise Analytics API into a weekly dashboard and adjusts spend limits with a second script. She copied both from old examples. A colleague notices that they lack the version header found in the company's Messages calls and asks whether that is intentional.

The header belongs there. On September 1, 2026, the guides for these APIs were updated to show `anthropic-version`, the header for API versions:

- the Claude Enterprise Analytics API
- the Compliance API
- the Admin API's Claude Enterprise endpoints for user management and spend limits

Every request to these endpoints should send `anthropic-version`, as in the rest of the Claude API. The analyst adds it to the dashboard pull and to the spend-limit script, and to any user-management calls she writes later.